Where the project ID and user profile ID go in an Enterprise Frontier Safeguards (EFS) request depends on which Amazon Bedrock API the platform calls, streaming or not. An `anthropic-workspace-id` header with `user_profile_id` in the body is the Messages pattern. An `X-Amzn-Bedrock-ProjectIdentifier` header, again with `user_profile_id` in the body, belongs to `InvokeModel`. A body field `projectIdentifier`, with `user_profile_id` placed inside `additionalModelRequestFields`, is how `Converse` takes them. Code written against an AWS SDK supplies the end customer's project under the name `projectIdentifier`.